**Q: My Claude Code hook prints a big test log, and I expected the whole thing to land in Claude's context. Only the preview and a path showed up. Why?**

Your hook's output likely crossed a size threshold. Claude Code 2.1.89 (April 1, 2026) changed how large hook output was handled: anything over 10,000 characters was saved to disk instead of being injected directly into context. In its place, Claude Code provided the file path and a 2,000-character preview.

The expectation that everything gets injected matches the behavior that this release replaced. If you want the output to stay clear of the save-to-disk handling, keep it at or under 10,000 characters, for example by printing only the failing tests.